When the `command-channel-status` event never fires in a Zoom Video SDK Web app, a missing method call after joining explains it. That event reports whether the command channel, used for custom messages between participants, is connected. The Zoom plugin's example in Anthropic's knowledge-work-plugins repository warns that the channel may never connect unless the app, once `client.join()` has completed, calls `client.getCommandClient()`.

```javascript
// 3. Activate command channel (MUST be after join)
const cmdClient = client.getCommandClient();
```